Hannah runs legal operations for a retailer and never remembers slash commands. The customer service head has just asked her whether the company's rules allow a new AI tool, and she wants to put the question to Claude in ordinary words.

The policy-monitor skill in Anthropic's claude-for-legal repository, which checks a company's AI policy against its practice, is written to be used on everyday phrasing. Its description in the ai-governance-legal plugin lists the kinds of request it is meant for: "policy sweep", "does our AI policy cover this", "we want to start doing X — does the policy need updating" and "run the policy monitor". It is also meant for use on a recurring schedule. Hannah's question is close to "does our AI policy cover this", so she can type that and describe the tool the service team has in mind.